**A known SSH host key that still fails verification in Claude Desktop**

Claude Desktop's built-in SSH client depends on `ssh-keygen` for its host key check. If something on the device prevents that program from running, an application control policy for instance, the check fails even though the key is known. The remedy is to permit `ssh-keygen` to run. With the built-in client, the connection test labels host key failures "Host key changed or not trusted".